**Secret reference column in a Claude Tag custom connector**

The **Secret reference** column on the claude.ai custom connector form takes the id of an entry in the secrets file of Claude Code's self-hosted Agent Proxy, so the token stays on the proxy's side. For a **Bearer** credential, select **Use secret references from your self-hosted agent proxy**, keep `Authorization` as the header name, and enter an id such as `example-api-token`. The form stores it as `secret:example-api-token`. The target host, such as `api.example.com`, has to appear in two places: the connector's **Allowed websites** field and the entry's `allowed_hosts` list.